A solo developer on an individual Claude API account who wants to know where the spend goes has to estimate it from the application's code, because measured reports are out of reach for that account type. Organizations can measure instead, provided that they hold the credential matching their organization type and platform; those that lack it also fall back to a code-based estimate. The reports in question are served by the Usage and Cost Analytics API.